**Q: Can I sell an OFL font on its own if I've reworked it first?**

No. Condition 1 of the SIL Open Font License (OFL) 1.1, reproduced in the anthropics/skills repository's THIRD_PARTY_NOTICES.md, says that neither the Font Software (the files released under the license) nor any of its individual components may be sold by itself. The rule covers Original Versions and Modified Versions alike, so reworking the font does not lift it, and neither does splitting off a single component for sale. The license does allow selling the font together with software, provided that each copy contains the copyright notice and the license.